**Tickets about a Screen Recording request**

A school district's help desk keeps hearing from office staff on Macs who don't know how to answer when Claude asks to record their screen. Nobody there uses the capture option, and the desk lead, Imani, wants the request gone.

For Claude Desktop on third-party (3P) deployments, the boolean key `quickEntryScreenshotsEnabled` (since 3.6556.1) decides whether macOS users can screenshot their screen or other apps' windows in Quick Entry. Turned off, it never asks for Screen Recording access:

```json
{ "quickEntryScreenshotsEnabled": false }
```

One side effect reaches chats: another app's window mentioned with @ arrives without its picture. The key doesn't cover screenshots taken with the operating system's own tools and pasted in, or pictures that Claude takes of its own content. A local MCP server or desktop extension can still capture the screen; see `isLocalDevMcpEnabled` and `isDesktopExtensionEnabled` for those.